**One-line fields in `patches.json`**

`title`, `summary`, `tests_run` and each claim's `evidence` are one-line fields in `patches.json`, the fix record of the Claude Security plugin for Claude Code. They are written into the `#` comment header of the patch file. Each attack path's `text` becomes one bullet of a note. An embedded line break in any of these values is folded to a space. Longer explanation belongs in the note fields, which are markdown body rather than header lines.